**Which team roles were handed control of the plugin catalog?**

Deepak keeps a spreadsheet, updated by hand, of which custom roles may look after his company's plugin catalog. It drifts out of date every time another admin makes a change.

He can replace it with two activity types from Anthropic's Compliance API feed, `GET /v1/compliance/activities`. A `marketplace_manager_role_assigned` activity appears when an admin lets an RBAC (role-based access control) custom role manage an organization plugin marketplace. A `marketplace_manager_role_unassigned` activity appears when an admin takes that ability away from the role.

```
GET /v1/compliance/activities?activity_types[]=marketplace_manager_role_assigned&activity_types[]=marketplace_manager_role_unassigned
```

Both types include `marketplace_id`, the tagged ID of the marketplace, and `role_id`, the tagged ID of the role. Deepak's script pairs the two fields to track each grant and each removal, paging through results until `has_more` is `false`.